# Webhooks in Claude Managed Agents

An application built on Claude Managed Agents needs to learn when a resource changes state, for example when a session goes idle. It can hold an SSE (server-sent events) stream open, it can poll, or it can receive webhooks. With webhooks, Anthropic sends an HTTP POST to an HTTPS endpoint that you operate whenever a Managed Agents resource changes state.

These deliveries are deliberately thin. A payload names the event type and the IDs of the resources involved, and it carries nothing else about them. A handler that needs the session's current state fetches the session after the notification arrives.

Direction matters, because developers use the word "webhook" for two different things around agents. Managed Agents webhooks travel from Anthropic to you and report on session and vault state. A GitHub push handler that calls `sessions.create()` also handles a webhook, but that one comes from a third party and starts a session. It is ordinary application code on your side, and Anthropic defines no wire format for it.

An endpoint does not receive every event. Subscriptions are made per event type, which is the value found in the payload's `data.type` field, such as `session.status_idled` or `vault_credential.refresh_failed`. Only the subscribed types are delivered to that endpoint.

Each delivery is signed with an HMAC, a keyed hash that lets the receiver check that the request is authentic. Three headers accompany every request: `webhook-id`, `webhook-timestamp` and `webhook-signature`. The format does not use a lone `X-Webhook-Signature` header, so code that looks for one is written against the wrong scheme.